`x-api-key` and `anthropic-workspace-id` are two separate headers on raw HTTP calls to the Claude API, and each holds its own value. The first contains the API key and authenticates the request. The second contains a workspace ID of the form `wrkspc_...`, which is required when the key is scoped to the whole organization. Admin API requests refuse the workspace header, so it is omitted from them.

```bash
-H "x-api-key: $ANTHROPIC_API_KEY" \
-H "anthropic-workspace-id: wrkspc_..."
```